Some turns of a Claude API conversation are trivial and others are demanding, and the same holds for subtasks handed to parallel subagents. If thinking dominates the output, it can be reduced selectively: message by message where turns differ, or subagent by subagent, each with a model of its own as well. The setting that does this is effort. Lowering it gives up capability directly in exchange for time, and both the usual wait and the slowest cases need measuring.